**Decision guide: answering a review case in the beta Compliance API**

These questions apply before you respond to a review case through the Claude platform's beta Compliance API.

**What has Anthropic done to the flagged traffic?** A `BetaComplianceReviewEnforcementAction` describes an action that Anthropic took on it. If you see `type: "refusal"`, the action is a `BetaComplianceReviewRefusalAction`, and at least one listed message ended in a refusal. If you see a type you don't recognize, accept it, because new types can appear.

**What does Anthropic's label say?** The label is a `BetaComplianceReviewPolicyCategory`. Read `benign` as reviewed and found within acceptable use. Read `undetermined` as a sign that the reviewed records do not support a category judgment.

**Did the messages violate a policy?** Your conclusion is a `BetaComplianceReviewDetermination`. Choose `"violation"` if the messages violated a policy, and `"no_violation"` if they violated none.

**Should a message's verdict name a category?** That depends on the determination in its `BetaComplianceReviewVerdictParam`, the object that holds your conclusion on one message.

- With `violation`, you may add `policy_category`, using one of the values that the request's `policy_categories` accepts. The field is optional.
- With `no_violation`, leave `policy_category` out.

**Is your conclusion settled?** Send it only when it is:

```
POST /v1/compliance/review/cases/{case_id}/respond
```

Respond to Review Case closes the case, and no closed case can be reopened.